# Risk register: linking cloud accounts for Claude user profiles

Scope: AWS accounts (Amazon Bedrock) and Google Cloud projects (Claude Models on Google Cloud, Google managed) that a platform links in Anthropic's Verification Portal so that the user profile IDs on its requests map to its end customers. One constraint underlies every entry: the platform has no way to unlink an account or project on its own.

**R1. Existing access disappears.**
*Cause:* a link can end something Anthropic granted the account or project earlier, such as a data retention exemption.
*Control:* find out whether it already has access of its own, and if so, ask the Anthropic account team before linking.

**R2. Zero data retention (ZDR) reaches a whole project.**
*Cause:* on Claude Models on Google Cloud (Google managed), linking can give ZDR to every end customer in the project once the company accepts ZDR terms.
*Control:* review linked projects and their end customers before those terms are accepted. Self-service unlinking isn't available as a rollback.

**R3. An AWS link starts in the wrong place.**
*Cause:* someone uses **Linked accounts** in the portal for an AWS account meant to have Enterprise Frontier Safeguards or ZDR.
*Control:* such links always originate from AWS. Get the method from the account team.

**R4. The purpose question is answered wrongly.**
*Cause:* while completing verification, the person who started the link might be asked what the account or project is used for.
*Control:* agree on the answer first. It is **Customer use** when end customers are served. A correction afterward might require Anthropic support.

**R5. An unfinished link is treated as done.**
*Control:* close the task only when the portal displays **Linked** for the account or project.